**Send to Claude** and `@claude` are the two ways to pass a comment on a design or deck to Claude in Claude Desktop on third-party (3P). The comment goes to the chat or task that the design or deck was last open beside, or else to the one that made it. If neither is available, a comment sent from the design's or deck's own page starts a new task, unless the Claude tab is off. In 20.3155.0 or later, a comment sent while the design or deck is open beside a Code session goes to that session.